Anthropic-managed storage doesn't receive Sealed Safety Data when writes to a customer-owned Amazon S3 bucket fail under Enterprise Frontier Safeguards (EFS, in beta). Anthropic retries the writes for a limited time instead. On Claude Platform, whatever Anthropic hasn't recovered about 72 hours after the data was sent gets deleted. That time can be shorter on Claude Platform on AWS, so tell your Anthropic account team as soon as you notice the failure.